Before any code is touched, Claude can report what a move to Claude Opus 5.6 would break:

```text
/claude-api list what breaks moving to claude-opus-5-6. Don’t edit code.
```

Prompts can be revised with a similar limit on what gets changed:

```text
/claude-api update this project’s prompts for claude-opus-5-6. Only fix behavior that I confirm.
```

Both are ordinary-language requests to the `/claude-api` command, which can also migrate the project or build a small new app on the model.